Before upgrading a CRM sales assistant from Claude Opus 5.5 to Claude Fable 5.2, a developer notices that the vendor's MCP server, reached through the MCP connector, sometimes publishes new tools mid-conversation. That has caused no trouble so far.

The upgrade changes the picture. Preserved thinking checks that the conversation before a replayed `thinking` block is unchanged. With the MCP connector, a tool list that differs between requests counts as an edit for Claude Fable 5.2 blocks. It is not an edit for Claude Fable 5.1 or Claude Opus 5.5 blocks, which explains the quiet history.

On any model with preserved thinking, the advice is the same: test the integration, or pin the MCP server's tool list where pinning is supported. The MCP connector documentation describes this under "Pin an MCP server's tool list".